`VIDEO_SDK_BASE_URL` gives the base URL for the backend of an app built on the Zoom Video SDK. The Zoom plugin for Claude, which lives in Anthropic's knowledge-work-plugins repository, marks the variable as optional in its Video SDK environment variable reference and says to set it to the app's deployed environment.